Building a virtual microphone with the Zoom Video SDK for Windows means implementing four callbacks:

```cpp
void onMicInitialize(IZoomVideoSDKAudioSender* sender) override;
void onMicStartSend() override;
void onMicStopSend() override;
void onMicUninitialized() override;
```

They are declared in a C++ header that first includes `zoom_video_sdk_interface.h` and then uses the macro `USING_ZOOM_VIDEO_SDK_NAMESPACE`. The class holding them derives from the SDK's `IZoomVideoSDKVirtualAudioMic` interface. In the Send Raw Audio example of the Zoom plugin, from Anthropic's knowledge-work-plugins repository, that class is called `VirtualMic`.